**Q: What status codes should my error handling expect when code inside a `limited` Managed Agents cloud sandbox calls the Claude API?**

Plan for 400, 403 and 404. In Claude Managed Agents (beta, header `managed-agents-2026-04-01`), certain Claude API calls fail when they come from a `limited` cloud sandbox. The code you get depends on what the call does and on who owns the key: the session's organization or another organization. Creating an agent, for example, returns 400 with the session's organization's key and 400 or 403 with another organization's key. File uploads and downloads with another organization's key return 404.

Before December 14, 2026, only some of these errors apply, and the rest arrive in stages from that date. The published list of failing calls is not exhaustive, so the API can also reject calls that are absent from it.